Setting the SDK retry count to `0` has a side effect for Claude fast mode fallback code. The usual goal is to fail immediately on a rate limit error and switch to standard speed, but the same value also stops the SDK from retrying other transient errors, including overloaded and internal server errors. Code that uses `max_retries=0` in Python, or the equivalent such as `maxRetries` in TypeScript, should therefore resend the request itself after those errors.